A public library's reading-recommendation bot sends a long catalog summary with each question, yet its Python log shows tiny prompts. The log records `usage.input_tokens` under the label "prompt size", and the developer wonders whether the catalog text is being sent at all.

The label is wrong once prompt caching is active on the Claude API. `input_tokens` holds only the uncached remainder, the tokens processed at full price. Tokens written to the cache on this request appear in `cache_creation_input_tokens`, and tokens served from it appear in `cache_read_input_tokens`. The real prompt size is the sum of all three:

```python
total_prompt = (
    response.usage.input_tokens
    + response.usage.cache_creation_input_tokens
    + response.usage.cache_read_input_tokens
)
```

Logging `total_prompt` accounts for the catalog summary, whether it was written, read or processed uncached on that request.